**Passing the API key, version and beta to a Managed Agents session**

When curl posts events to a Claude Managed Agents session on the Claude API, the request can state its body format, its version, its beta and its credentials in headers. In Anthropic's example call, the key stored in `$ANTHROPIC_API_KEY` travels after the word `Bearer`, the version is dated `2026-10-21`, and the beta is `managed-agents-2026-04-01`. Written out, these are the headers of the beta Send Events request:

```
Authorization: Bearer $ANTHROPIC_API_KEY
anthropic-version: 2026-10-21
anthropic-beta: managed-agents-2026-04-01
Content-Type: application/json
```